**When marketplace validation cannot check anything**

Sometimes validating plugin marketplace content through the Plugins API, in a Claude Enterprise organization, produces no validation at all: the repository or archive is unreadable, or `marketplace.json` is absent, badly formed, or exceeds a limit. The report explains such a failure in `manifest_error` and gives its code in `manifest_error_code`. A plugin count of zero can accompany this, since an unreadable `marketplace.json` yields `0` where the number of declared plugins would normally appear, in `total_plugin_count`.